**Rejected Azure credential or missing resource access**

An Azure credential can be turned away by Microsoft Foundry, and a current credential can still belong to an identity that has no access to the Foundry resource. Foundry responds to these problems with a 401 or 403 status. Claude Code v2.1.273 and later handles both statuses under one message, so the error covers a bad credential as well as missing access. That message starts with `Microsoft Foundry authentication failed`, the only part whose wording stays the same across setups.